An automated coding loop gathers customer feedback from various channels, synthesizes it and triggers coding agents to turn it into pull requests. When Asana ran such loops on its own product, its cycle times and releases slipped, because the cycles were getting bloated by automatically generated changes. Chief Product Officer Arnab Bose summed up the lesson in Anthropic's September 29, 2026 article: "Code generation is now no longer the bottleneck," he said. "The bottleneck is around planning, decision-making, and refinement."